**Code review: is `new BetaManagedAgentsAlwaysAllowPolicy()` missing an argument?**

*A junior dev submitted it with empty parentheses after our C# upgrade. It looks to me like the type never gets set.*

The code is correct for the Claude C# SDK v13, which uses API version `2026-10-21`. Required properties with a single possible value lost their enums in v13, and the constructor now fills in the value. A class that has no other required property is therefore built with an empty constructor:

```csharp
new BetaManagedAgentsAlwaysAllowPolicy()
```

You will likely review more changes like it. Nearly all the removed enums belonged to the `Type` property of classes under `Anthropic.Models.Beta`, in `Agents`, `DeploymentRuns`, `Deployments`, `Dreams`, `Environments`, `MemoryStores`, `Sessions`, `UserProfiles`, and `Vaults`.